Salesforce, HubSpot, NetSuite, QuickBooks, Snowflake, Databricks and Tableau are examples of systems that one Claude marketplace data agent can connect to. Admin approval is the limit on those connections: the agent links only to systems that the company's admin has approved. According to its listing, this is how Coefficient SuperAgent reaches a company's business data.